A skill bundle is what you upload to create a custom skill, your own package of agent expertise, for Claude Managed Agents (beta). It consists of a directory with a `SKILL.md` file and whatever supporting files the skill needs. You can send it as a single zip archive or as individual files. Either form is uploaded directly to the Skills API with the Create Skill request, and the Files API plays no part.